**Following pushes from a Claude Agent SDK session**

A push of several branches produces a separate event for each pushed branch in the Claude Agent SDK for TypeScript, a behavior introduced in 0.3.238. The branch name for a push has been available since 0.3.232, which began filling the `branch` field from the pushed ref. If the command changed directory with an inner `cd`, the reported directory is the one where the shell ended, as of 0.3.234. All of this arrives through the event named `vcs_state_changed`.